The finance lead at a translation agency approves a nightly agent job on one condition: she wants to know what limits its spending. The engineer says he set a cap, and she asks whether that covers the whole month.

It does not. A scheduled deployment in Claude Managed Agents can optionally carry a `budget`, along with files, GitHub, memory stores and vaults. That `budget` has the same shape as a session budget, with the amount in cents ("500" is $5), and it caps every run separately. The deployment's cumulative spend is not capped, so thirty nightly runs each get the full amount. Organization and workspace spend limits in the Console still apply on top.

One difference from sessions helps the engineer: unlike a session's budget, a deployment's `budget` can be cleared with `null` and set again.